Several Claude Code instances running at once must stay isolated from each other, and they should not sit waiting for approval of commands the organization already regards as safe. Isolation is supplied by Git worktrees, so the project has to live in a Git repository. The waiting is avoided by tuning permission settings. Those two items, the repository and the permission settings, are the infrastructure that parallel sessions need.